The path `/v1/skills/{id}` in the Claude Platform Skills API addresses one skill, chosen by the ID placed in the `{id}` segment. Two methods apply to it. `GET` fetches the skill, an operation named Get Skill. `DELETE` removes the skill, an operation named Delete Skill.

```http
GET /v1/skills/{id}
DELETE /v1/skills/{id}
```

Creating and listing skills happen one level up, at `/v1/skills`, where no ID appears in the URL.